**Blocking or gating tools on a plugin's MCP server**

To forbid one tool on a plugin's MCP server, or to require a prompt before each use in terminal Claude Code, an administrator marks it **Blocked** or **Ask each time** in **Organization plugin settings** (Enterprise Admin Console, **Desktop 3P > Plugins**), matched by **Server name**. A name collision overrides this. When the **Connectors** page's **Managed MCP servers** list contains the same name, Claude Code reads nothing but that entry's **Tool policy**, including an entry without one. The rules then have to be set on that entry.